**How do I start a Claude Code session on my self-hosted environment from a script? I expected `claude -p` to print the answer.**

With `--environment`, it creates the session and exits without waiting for Claude's reply:

```bash
claude -p "<prompt>" --environment <environment-id> --output-format json
```

Run it from a git checkout, because the CLI auto-detects the repository from the `origin` remote. Add the optional `--ref <branch>` to base the session's checkout on a named ref. Both flags require Claude Code v2.1.224 or later on the machine running the script.

To read the answer in a test, install a capture Stop hook on the test runner and wait for `$E2E_REPLY_DIR/<session_id>.txt`. Self-hosted environments are in public beta on Team and Enterprise plans.